`claude-api` and `plugin-authoring` are two skills updated in Claude Code 2.1.300. The `claude-api` skill now leaves Managed Agents sessions in place unless the user asks to archive or delete them. The built-in `plugin-authoring` skill improved its mod sharing: Claude scans a mod's files for keys before opening them, and it asks before scanning a folder outside the project.